`version` is an optional body parameter of Update Agent (`POST /v1/agents/{agent_id}`) in the Claude Managed Agents beta. It guards against concurrent overwrites. The caller supplies the agent's current version, an int32 of at least 1 taken from a create or retrieve response. If that number does not match the version the server currently holds, the request fails. When `version` is omitted, no comparison takes place and the update is applied unconditionally.

```json
{"description": "updated", "version": 1}
```